**What gets logged when I allow a new domain for Claude Tag and later tweak it?**

*Total beginner. I added a domain to a Bundle on Monday and gave it another host on Tuesday. What should I find in the Activity Feed?*

Expect two events, provided the Compliance API was on for your organization both days. Monday's addition is `ccr_agent_proxy_rule_created`, and Tuesday's edit is `ccr_agent_proxy_rule_updated`. The names say "proxy rule" because that term covers a domain entry, as well as the hosts and paths that get a Bundle credential. Each event describes the entry as it was once that change was made, so Tuesday's `hosts` normally shows the old host together with the new one. The events are the same whether you worked in claude.ai or with the Claude Tag API, a beta for Claude Enterprise organizations only.